Priya, a first-year nursing student, has noticed that she finishes her pharmacology worksheets quickly with an AI assistant but cannot recall the material a week later. She wants a structured way to change how she studies and has under an hour free on Sunday.

The lesson "AI as a learning partner", part of the Claude Academy course AI Fluency for Students, fits that slot: it takes 45 minutes. It teaches four things: telling apart using AI to do work and using AI to learn, applying the 4Ds (Delegation, Description, Discernment and Diligence) to learning, creating an AI learning partner that enhances rather than replaces learning, and building a living learning journal that tracks growth over time. Priya watches the lesson's video, then works through the exercise with Claude or another AI assistant she prefers.